Connecting a Claude Managed Agents agent to an MCP server such as the one at `https://api.githubcopilot.com/mcp/` begins with a declaration on the agent. The declaration gives the server a name and a URL and contains no authentication. In the Anthropic Java SDK's beta classes, it is written as a `BetaManagedAgentsUrlMcpServerParams` object handed to `.addMcpServer(...)` on `AgentCreateParams.builder()`.

```java
import com.anthropic.models.beta.agents.BetaManagedAgentsUrlMcpServerParams;

var builder = AgentCreateParams.builder()
    .name("GitHub Assistant")
    .addMcpServer(BetaManagedAgentsUrlMcpServerParams.builder()
        .name("github")
        .url("https://api.githubcopilot.com/mcp/")
        .build());
```